# Four wrong assumptions about Compliance API chat exports

Teams at Claude Enterprise organizations can bring expectations from ordinary file stores to the Compliance API for claude.ai content. These four do not hold.

**"There must be an endpoint that lists all files."** Files and artifacts are fetched by ID and have no independent listing. The IDs come from the `files`, `generated_files` and `artifacts` arrays on chat messages, or from the project attachments endpoint for project-level uploads. The exception is List code artifacts, which does list its artifacts, Claude Docs documents among them.

**"A download gives back what the user uploaded."** The file content endpoint serves the version that claude.ai stored. Images may be processed copies. For some chat attachments, including Word files, PowerPoint files and some PDFs, the stored version is extracted text, delivered under the original file name. The Compliance API cannot provide the original in those cases.

**"Everything a cloud session produced is in the chat."** When a chat continues in a session in the cloud, Get chat messages omits files that Claude did not hand to the user, such as a script's intermediate output. They appear in neither `files` nor `generated_files`, and nothing downloads them. The session's attempted network connections are not listed by any endpoint; only the returned tool calls and results reveal network activity.

**"Any change to a chat bumps `updated_at`."** Editing a chat's tags (user-set labels such as a cost code) might not. An export driven by `updated_at` can miss the edit, so read `claude_chat_tags_updated` in the Activity Feed. That activity is not recorded when a chat enters or leaves a project.